In a Ruby inventory assistant for a hardware shop, a developer replaces the list of conversation messages between two manual steps and expects to be fully in charge of the history from then on. That is not what happens, because the position of the assignment matters.

The Ruby SDK's tool runner (beta) runs the tools Claude calls and normally keeps the conversation for the application. Taking over message history means the application assumes that job. Reassigning `runner.params[:messages]` counts as a takeover only when the assignment is made inside an `each_message` or `each_streaming` block. The same line written between two `next_message` calls does not take over, and every `next_message` call returns with that turn's assistant message and tool result already appended.

For the inventory assistant, the fix is to iterate with `each_message` or `each_streaming` and move the reassignment of `runner.params[:messages]` into that block.